A birdwatching app gives Claude two ways to identify a sighting: a lookup in the app's own species database and web search. The developer wants one routine that tells Claude whenever either of them breaks.

The Claude API treats these two kinds of tool differently. The database lookup is a client tool, meaning the app's code runs it. When it fails, the app replies with a `tool_result` block that has `is_error` set to `true`:

```json
{
  "type": "tool_result",
  "tool_use_id": "toolu_01A09q90qw90lq917835lq9",
  "content": "Species database timed out. Try the lookup again.",
  "is_error": true
}
```

Web search is a server tool, which Claude runs internally. The app sends no `is_error` result for it. If a search hits a network issue, the API itself returns the error inside that tool's result block. The developer's error-reporting routine therefore belongs only on the database path.